**Where an agent's old tools remain after a fix**

An investigation of an agent flagged by risk detection in Claude Managed Agents has four stages. The administrator opens the findings, reads the finding along with its evidence, applies the recommended fix, and updates the agent's existing sessions. A typical case is a support triage agent whose session is rated high-risk because the agent obeyed instructions concealed in a ticket. The fourth stage exists because editing the agent leaves its earlier setup in use in two places.

The first place is the agent's existing sessions. A session holds on to the tools that it had when it started, so a change to the agent's tools doesn't reach it. The administrator begins by interrupting any sessions that are running. Each of the agent's sessions then needs one of two treatments: its tools are updated, or the session is archived.

These two treatments carry different risks. An archive is final, with no way to undo it, and the archived session can lose its files. An administrator who still needs a session's files has good reason to update that session's tools instead.

The second place is anything that pins the agent's old version. Coordinators and clients can both be pinned in this way, and they need to be updated as part of the same stage.